The `claude_plugin_archive_accessed` event can appear in the Compliance API Activity Feed when a member-owned plugin's archive is downloaded through the Claude Enterprise Plugins API. It identifies the API key (as `api_actor`), the plugin, its marketplace, the version and the owning member, all by ID and without names. Downloading the same archive again can add a further event. The feed should not be treated as a full list of downloads: the Plugins API returns the files even when nothing is recorded, and downloads of organization-owned plugins' archives are not recorded there.